An online bookstore's self-hosted Claude Managed Agents server already accepts tokens from the company's OpenID Connect identity provider. The administrator has just registered a native application there so that developers can sign in from their shells, but the server knows nothing about that application yet.

Terminal login connects the two through the issuer entry, the provider's block under `auth.issuers` in the settings file. The administrator adds two fields to that entry, `login_client_id` and `login_scopes`:

```yaml
auth:
  issuers:
    - name: okta
      issuer_url: https://login.example.com/oauth2/default
      audiences: [api://cma-server]
      roles:
        - group: cma-admins
          role: admin
        - group: "eng-*"
          role: developer
      login_client_id: 0oa1b2c3d4e5f6g7h8i9
      login_scopes: [openid, cma-server.access]
```

After saving the file, the administrator restarts the servers. That finishes the administrator's share of the work. Each developer can then run `cma-server-admin login` and use the `ant` CLI under their own identity.